**A notes file that only ever grows**

Five contributors to an open-source library share one file of project instructions for Claude Code. Everyone adds to it and nobody removes anything. It has passed 400 lines, and a maintainer now wants to add the project's commit message convention.

That file, `CLAUDE.md`, should stay under roughly 200 lines. Claude Code prepends it to every turn, so each line occupies space in the context window, the maximum amount of text the model can consider at once, on every single message. The limit works as a budget: when something new needs to go in and there is no room, something old has to come out.

The maintainer should first cut the file back below about 200 lines. Once it sits near that size again, adding the next convention means picking an older note and deleting it.